# Risk Calibration in the product-legal Plugin

The `product-legal` plugin, published in Anthropic's GitHub repository anthropics/claude-for-legal, is set up through a skill called `cold-start-interview`. The skill connects to the user's launch tracker, reads earlier launch reviews and learns the company's risk calibration, meaning its own pattern of which issues stop a launch and which do not. It is intended for three occasions: a fresh install, the onboarding of product counsel, and a plugin config that still holds placeholders.

## The premise

The interview starts from the view that product counsel is company-specific in a way other legal practices are not. Two contrasts illustrate the claim. An issue that blocks a launch at a fintech is an FYI at an ad-tech company. A single feature is high-risk for a company under a consent decree and routine for a company the FTC has never heard of.

## The evidence

Because calibration varies by company, the skill draws it from the company's own record. Claude is told to take 10 past launch review documents, from the tracker or from Drive, as seed docs and to read every one. From these it is to build a risk calibration table based on what actually blocked versus what shipped, and to show the table to the user for confirmation.

## The result

The completed practice profile is written to this config path, with parent directories created as needed:

```
~/.claude/plugins/config/claude-for-legal/product-legal/CLAUDE.md
```

Its sections follow the template at `${CLAUDE_PLUGIN_ROOT}/CLAUDE.md`, which serves as the scaffold.